Budget requested and thinking consumed are two separate numbers on a Claude extended thinking request. Extended thinking, deprecated on the Messages API, lets a developer set a target with `budget_tokens`, yet Claude Haiku 4.5 may finish reasoning long before reaching it. Comparing the target with real consumption shows how to adjust the budget. The response reports that consumption in the field `usage.output_tokens_details.thinking_tokens`.